An overnight job uses Claude to operate a print shop's layout software. One morning the run has failed partway, apparently on a click outside the screen, and nobody can reconstruct what happened.

Claude's computer use tool leaves execution to the application, so two safeguards belong in its code. It should check that each requested action is safe and valid before running it, and it should log every action's type, parameters and result for troubleshooting. In Python:

```python
import logging

display_width, display_height = 1024, 768

def validate_action(action_type, params):
    if action_type == "left_click" and "coordinate" in params:
        x, y = params["coordinate"]
        if not (0 <= x < display_width and 0 <= y < display_height):
            return False, "Coordinates out of bounds"
    return True, None

def log_action(action_type, params, result):
    logging.info(f"Action: {action_type}, Params: {params}, Result: {result}")
```

The validator rejects a `left_click` whose `coordinate` falls off the display. The log gives the shop a record of each step.